**`data`, `starting_at` and `results` in a Messages Usage API response**

`data` is the list of time buckets (fixed intervals of aggregated usage) in a Messages Usage API response from the Usage & Cost Admin API. Each bucket has a `starting_at` timestamp and a `results` list. A bucket's total for any metric is the sum of that metric over all entries in `results`. In Python, with `response` as the parsed JSON:

```python
for bucket in response["data"]:
    date = bucket["starting_at"][:10]
    bucket_output = 0
    for result in bucket["results"]:
        bucket_output += result.get("output_tokens", 0)
```